The developer of a library digitization tool checks Claude's PDF text extraction by skimming the output and deciding that it looks fine. She wants a repeatable test for her Agent Skill, the packaged instructions that Claude loads for this task. A data-driven evaluation records the test as JSON:

```json
{
  "skills": ["pdf-processing"],
  "query": "Extract all text from this PDF file and save it to output.txt",
  "files": ["test-files/document.pdf"],
  "expected_behavior": [
    "Successfully reads the PDF file using an appropriate PDF processing library or command-line tool",
    "Extracts text content from all pages in the document without missing any pages",
    "Saves the extracted text to a file named output.txt in a clear, readable format"
  ]
}
```

This example has four fields. `skills` names the Skill, `query` holds the request, `files` lists the input, and `expected_behavior` serves as a simple testing rubric. There is currently no built-in way to run such evaluations, so she can create her own system for checking results against the rubric.